A game studio's on-call engineer has a maintenance window tonight to roll back the self-hosted Claude Managed Agents deployment behind its playtest-analysis agents. She wants everything gathered in advance so that she doesn't stall halfway through restoring the database backup.

The restore needs these items:

* **The backup and its backup key**, both created when the database was backed up. The commands call them `cma_server-<old-version>.dump.age` and `cma-backup.agekey`, which she replaces with their paths.
* **The `age` encryption tool**, version 1.4.0 or later, which decrypts the backup.
* **The old release's archive and settings**, with idle cleanup turned off.
* **Disk space for two databases**, since the current database stays until she deletes it.
* **A database administrator login**, if the deployment is on Kubernetes, to create, rename and delete databases.

The studio deploys on Kubernetes, so she arranges the administrator login along with the other four items.